Alert hygiene, in the metrics-review skill of Anthropic's product-management plugin, is a set of four rules for metric alerts. First, every alert should be actionable: if nothing can be done about it, it should not be an alert. Second, alerts need regular review and tuning, because too many false positives lead people to ignore all alerts. Third, each alert gets a defined owner who responds when it fires. Fourth, severity levels should be appropriate, since "Not everything is P0."